# Decision Guide: What wage-hour-qa Researches for Each Question

The wage-hour-qa skill, from the employment-legal plugin in Anthropic's anthropics/claude-for-legal repository, treats common wage-and-hour questions as jurisdiction-specific and time-sensitive. It assigns each one a research task for Claude.

**If the question is "Is this role exempt?"** Claude researches salary thresholds at the federal and state levels together with the duties test(s). Current figures must be verified, because the skill notes that several states adjust thresholds annually by indexing and several tier them by employer size.

**If the question is "Do we have to pay overtime for X?"** Federal FLSA overtime is only part of the research. The skill points out that some states impose daily overtime and double-time rules absent from federal law, so daily OT, double-time and alternative workweeks are examined as well.

**If the question is "Do we have to provide meal/rest breaks?"** The task covers the state rule and any penalty pay that follows a missed break.

**If the question is "When is final pay due?"** Many states, the skill says, set different timing for a termination than for a resignation. Claude looks for that difference and for waiting-time or late-pay penalties.

**If the question is "Do we have to pay out accrued PTO?"** The skill describes three patterns: some jurisdictions require payout, some leave it to employer policy, and some make it turn on how the accrual plan is designed. Research includes any carve-out for accrual-cap or use-it-or-lose-it policies.

**If the question is "Can we classify this person as a contractor?"** Unless the facts are already clear, the question goes to `/employment-legal:worker-classification`. Which classification test applies depends on the jurisdiction and the purpose.